`rbac_role` is the Admin API object type for a Claude Enterprise custom role. Listed roles carry `id`, `display_name`, `created_at` and `updated_at`. `GET /v1/organizations/rbac_roles` lists them, and `GET /v1/organizations/rbac_roles/{rbac_role_id}` returns one by ID. Both requests need the `read:members` scope. The Python SDK calls are:

```python
client = anthropic.Anthropic()

roles = client.beta.organization.rbac_roles.list(limit=20)
for role in roles:
    print(f"{role.id}: {role.display_name}")

role = client.beta.organization.rbac_roles.retrieve("rbac_role_01CdEfGhIjKlMnOpQrStUv")
```